Gustavo supports a retail company's developer portal. His code for adding staff to Workspaces treats every unsuccessful reply the same way and prints "something went wrong". He wants a reliable field to branch on.

With the Claude API's Create Workspace Member endpoint, a beta organization endpoint, that field is `error.details.error_code` in the response body. The error codes specific to this endpoint appear there as the value. There are two of them: `workspace_member_limit_exceeded`, which comes with HTTP status 400, and `sandbox_egress_restricted`, which comes with HTTP status 403.

Those two are not the only possible failures. Like any method in the API, Create Workspace Member can also return the general HTTP errors. Gustavo writes three branches: one for each endpoint-specific code, and a fallback that reports the HTTP status for anything else.